**First week with Claude Platform on AWS, and I've been told to "enable the Compliance API." Where is that, and will my permissions be enough?**

Open the Compliance page in the Claude Console at https://platform.claude.com/data-controls/compliance and use the **Compliance API** toggle. It has to be on before you can read the Activity Feed, where Access Transparency delivers its `anthropic_access` records of Anthropic personnel viewing your data.

Your IAM principal needs the `aws-external-anthropic:UpdateComplianceSettings` action on `Resource: "*"`. If the principal has the `AnthropicFullAccess` policy, you're covered, because that policy includes the action. Otherwise, have the action granted with that resource value. After flipping the toggle, wait about 1 minute before requesting the feed.